**"Hooks as approval gates"**

"Hooks as approval gates" is a play in the Deploy stage of Anthropic's AI-native SDLC playbook (August 21, 2026). It describes a hook as a script that runs before Claude acts and can allow, ask or block. The ask outcome pauses the action until a specific person approves, which is what release gating needs. Hooks are not specific to deployment, though; they run wherever Claude acts. During Build they can block edits to migrations and infra that lack a change ticket, and during Test they can stop the agent editing test files in a fix task.